An infrastructure engineer picks up a ticket on Monday morning: stand up the sector-research agent for the equity team. He has cloned the code and needs to know which settings to supply and what to run.

The `market-researcher` managed-agent template in Anthropic's GitHub repository anthropics/financial-services needs three environment variables: `ANTHROPIC_API_KEY`, `CAPIQ_MCP_URL` and `FACTSET_MCP_URL`. The last two relate to the CapIQ and FactSet connectors, which the template uses read-only. From the template's directory, `managed-agent-cookbooks/market-researcher`, he exports them and runs the deploy script with the template's name:

```bash
export ANTHROPIC_API_KEY=sk-ant-...
export CAPIQ_MCP_URL=... FACTSET_MCP_URL=...
../../scripts/deploy-managed-agent.sh market-researcher
```

The script uploads the skills, creates the leaf workers (`sector-reader`, `comps-spreader` and `note-writer`, the agent's specialist workers) and calls `POST /v1/agents` with the resolved config.